From 3 months to 4 weeks: that is how far the creation timeline of an annual UK music industry report shrank once its authors worked with Claude, according to an Anthropic customer case study. Writing, which previously took 4 weeks, took just a few days. The report is "State of Electronic Music," and the company behind these figures is Audience Strategies, a Claude Enterprise customer.